A secondhand bookshop writes catalog blurbs for its whole inventory with one Claude API batch. The report shows every request as successful, but a few listings go live with no blurb.

Refusals in a batch are reported under success. A refused request has `result.type: "succeeded"`, and the evidence is in its message: `stop_reason: "refusal"` and the same `stop_details` object that a refusal carries outside a batch. The import script should check `stop_reason` on every succeeded result and set the refused ones aside for a retry.

Adding `fallbacks`, the setting that lets another model answer a declined request, won't work here, because batches don't take it. With a `server-side-fallback` beta, creating the batch fails with a 400 error that names the request. Without such a beta, that request comes back as an errored result.